Priya handles on-call for a Rust payments-support bot. Her logging code records the request id of each Claude API call by asking the `Unvalidated` result, the type used when a call is made with `unvalidated()`. After an upgrade, that approach no longer fits.

In version 0.3.0 of the Anthropic SDK for Rust, released on 2026-12-18, `Unvalidated` lost its own `field()`, `header()`, `request_id()` and `request_workspace_id()`. For headers and the request id, Priya calls `with_response()` or `raw()` instead.

One detail can mislead her during the edit. The getters on `Unvalidated` whose names ended in an underscore were renamed `field()`, `header()`, `request_id()`, `fallback_from()` and `drag_from()`. So `field()`, `header()` and `request_id()` still appear on the type, but they are the renamed getters and not the methods that were removed. She should check each such call in her code.